**The `plugin_` prefix check on Plugins API requests**

`plugin_` is the prefix that every plugin `id` carries in the Plugins API, which is available to Claude Enterprise organizations only. An endpoint such as `GET /v1/organizations/plugins/{plugin_id}` answers `400` when the value in the path lacks that prefix. A value that has the prefix but is absent from your organization's plugin inventory gets `404` instead. The status code therefore separates a malformed identifier from a well-formed one that your organization does not hold.